**Connecting Claude to a warehouse's systems**

A developer at a logistics company wants Claude to answer questions using the shipment tracker and the inventory database. So far she has written a tool schema by hand for every lookup, and each new system adds another batch of them.

The Model Context Protocol (MCP) fits her goal. MCP is a protocol for connecting Claude to external services and data sources without manually writing tool schemas. It has two sides: MCP servers expose tools, resources and prompts, and MCP clients consume them.

To apply it, she builds an MCP server for the shipment and inventory functions, using the MCP Python SDK's decorators to define the tools. She then builds an MCP client that communicates with that server. The Claude Academy course "Introduction to Model Context Protocol" teaches both halves from scratch.